**Why did my customer-billed batch requests come back `errored`?**

*I put some requests into Message Batches on the Claude API and set them to bill a linked customer, as I do for regular calls. The results show `errored` with `invalid_request_error`.*

Requests inside Message Batches can't bill a linked customer under Claude Platform linked billing, which is in beta. The failure appears in the batch results: a request that bills a customer comes back as an `errored` result carrying `invalid_request_error`, with no error code. To run that work in a batch, send it billed to you. If Anthropic has limited your organization to billing customers, you can't do that, since such organizations can't use Message Batches at all.